When a slide in a deck needs a targeted change, such as a new chart, rebuilding the whole presentation is unnecessary. Select the slide, then state the change, for example "Add a chart showing the quarterly trend." The edit is made with formatting and surrounding context kept intact. This select-and-describe workflow is how existing slides are edited in Claude for PowerPoint, Anthropic's PowerPoint add-in for Pro, Max, Team, and Enterprise plans.